Cmd+K on Mac, or Ctrl+K on Windows, is the Link shortcut in Claude Docs and creates a link. Option+Return on Mac, or Alt+Enter on Windows, opens the link. The same Option+Return or Alt+Enter combination also opens a mentioned doc tab or doc, provided the mention is selected. A doc tab is one of the tabs within a doc, named that way to avoid confusion with the Tab key.